Half of Lucía's engineering group wants every experimental change to her code-review plugin immediately. The other half wants only tested releases. She has been emailing preview builds to the eager half by hand.

Claude Code supports this split through release channels built from two marketplaces. Lucía hosts two `marketplace.json` catalogs whose entries point at different refs (branches or tags) of the same plugin, one stable and one early-access. Each colleague adds the one they want with `/plugin marketplace add`.

The two files need different `name` values, such as `stable-tools` and `latest-tools`. Claude Code identifies a marketplace by its `name`, so a user can't have two marketplaces with the same name registered at once.

She also gives the two refs different `plugin.json` versions, or omits `version` so the commit SHA distinguishes them, because updates are detected by comparing versions.